The Claude Security GitHub Action can expose a credential that exists in the scanned code. Four outputs can show one: a review, a job summary, a code scanning upload, and a report handed to a second job. Anthropic's documentation gives the reason as "masking is a model's best effort." It adds a separate caution about results: "A clean review is not proof of absence."